**How to read all user profiles from A to Z with the Claude API**

The Claude API lists an organization's user profiles at `GET /v1/user_profiles`. Four query parameters turn that list into a complete alphabetical directory.

1. Set `order_by=name`. Without it, the endpoint sorts by `created_at`, the time each profile was created. Name sorting treats uppercase and lowercase ASCII letters alike.
2. Set `order=asc`. The default direction is `desc`, which would run the names in descending order.
3. Set `limit` to the largest page you want. It accepts 1 to 100, and a request that omits it returns at most 20 profiles.
4. Send the first request without `page`:

```bash
curl "https://api.anthropic.com/v1/user_profiles?order_by=name&order=asc&limit=100" \
    -H 'anthropic-version: 2026-10-21' \
    -H "Authorization: Bearer $ANTHROPIC_API_KEY"
```

5. Read `next_page` from the response. A string there is a cursor, a marker for the following page. Send it back as `page`:

```bash
curl -G https://api.anthropic.com/v1/user_profiles \
    -d order_by=name -d order=asc -d limit=100 \
    --data-urlencode "page=$NEXT_PAGE" \
    -H 'anthropic-version: 2026-10-21' \
    -H "Authorization: Bearer $ANTHROPIC_API_KEY"
```

6. Repeat step 5 until `next_page` is `null`, which means no results remain.

Profiles that have no name appear at the end of the listing. Switching to `order=desc` does not move them to the front, because unnamed profiles come last in either direction.

For a chronological list, use `order_by=created_at` instead. With that field, `asc` starts from the oldest profile and `desc` from the newest.